**How to add another search method to the multi-index Retriever**

The RAG pipeline in the Claude Academy course Building with the Claude API starts with two Python indexes, one for vector search and one for BM25 lexical search, wrapped by a `Retriever` class. A keyword-based index, a graph-based search or a specialized domain index can join them.

**1. Implement the protocol.** All indexes follow the `SearchIndex` protocol, which consists of `add_document()` and `search()`. Those two methods are all a new index needs.

**2. Pass it to the constructor.** `Retriever` accepts any number of indexes:

```python
def __init__(self, *indexes: SearchIndex):
    if len(indexes) == 0:
        raise ValueError("At least one index must be provided")
    self._indexes = list(indexes)
```

A third index is one more argument. With three index objects already created, the call looks like this:

```python
retriever = Retriever(vector_index, bm25_index, graph_index)
```

Calling `Retriever()` with no arguments raises the `ValueError` shown above.

**3. Load documents through the retriever.** Its `add_document` method forwards each document to everything in `self._indexes`, including the new index:

```python
def add_document(self, document: Dict[str, Any]):
    for index in self._indexes:
        index.add_document(document)
```

**4. Search as before.** The `Retriever` merges result lists with reciprocal rank fusion, a technique that combines each document's ranks from the separate indexes. An index that implements the shared interface is incorporated into that fusion automatically.

Structured this way, every search implementation remains a focused unit that can be tested, and the `Retriever` supplies a clean point where the strengths of all of them are combined in the final system.